# Webflow MCP: Connecting Claude to a Webflow Site

Webflow, as its listing on the Claude marketplace describes it, is a visual platform for building and running professional websites. Webflow MCP is the connection that links Claude directly to that platform.

The working method is conversational. A user states what they want in plain language, and the agent carries out the change in the user's actual Webflow site. The agent does not start from a blank slate. It draws on the design system, the content and the data that the site already holds.

Five kinds of work can start from a prompt: designing pages, managing CMS (content management system) content, adding motion, analyzing traffic and launching the whole site. All five happen inside the permissions that the user's Webflow workspace already has.

The listing also addresses people who have never used Webflow, telling them, "You do not need to learn the product first." It then describes what such a newcomer ends up with. The agent's output is a real website, with production hosting and a content management system behind it. The listing contrasts this with a code export, which the user would then be responsible for maintaining, and says that the agent's work is not that.